**Practice set: taking a custom skill from first upload to an agent (TypeScript)**

A support team is building a custom skill for an agent in Managed Agents on Claude Platform. For each stage, name the Skills API operation or the SDK field, then compare with the answer.

**1. The skill does not exist yet. Which request creates it?**
`POST /v1/skills`, the Create Skill operation.

**2. The skill exists with the ID `skill_abc123`. How does an agent receive it?**
Skills attach to the agent definition through `agents.create()`, which the TypeScript SDK exposes under `client.beta`. The Skills API ID goes into `skill_id`, with `type` set to `"custom"`:

```ts
const agent = await client.beta.agents.create(
  {
    name: "Support Agent",
    model: "claude-opus-5-6",
    system: "You draft replies to support tickets.",
    skills: [
      { type: "custom", skill_id: "skill_abc123" },
    ],
  }
);
```

**3. The entry above has no `version`. Is it incomplete?**
No. The field is optional and defaults to `"latest"`. Writing `version: "latest"` states the same thing explicitly, and a specific version number is also accepted.

**4. The team revises the skill. Should it repeat the request from stage 1?**
A revision of an existing skill calls for Create Version, `POST /v1/skills/{id}/versions`. The skill ID appears in the path because versions are a sub-resource of their skill.

**5. A reviewer wants to retrieve exactly one version. Which request does that?**
Get Version, `GET /v1/skills/{id}/versions/{version}`, which takes both the skill ID and the version in its path.